**Q: I'm writing a switch statement over the failure reasons for Claude account migrations in the Compliance API. Can I treat the list of values as fixed?**

No, include a default branch. The `account_migration_failed` activity from `GET /v1/compliance/activities` has a `failure_reasons` array explaining why a personal account's migration into the organization did not complete. Values may be added over time, and an unrecognized value should be treated as a generic failure.

The array is optional, it can hold several reasons, and it lists each reason once. In the value names, "source" means the member's personal account and "target" means the organization, as in `source_too_large` and `target_became_inactive`. The value `"unspecified"` is defined among the possible values but is never emitted.